To show a metric's trend separately for each category, the DataFrame `df` is grouped by its `category` column and each group's `value` is plotted against `date` as a line of width 2. A legend with a frame goes in the upper left, and the date labels along the x-axis are formatted automatically.

```python
for label, group in df.groupby('category'):
    ax.plot(group['date'], group['value'], label=label, linewidth=2)

ax.legend(loc='upper left', frameon=True)
fig.autofmt_xdate()
```

This is the line chart pattern of the data-visualization skill in Anthropic's Data Analyst plugin (anthropics/knowledge-work-plugins).